The `handbook-updates` skill in Anthropic's employment-legal plugin opens with two steps. Step 1 tells Claude to get the change: which handbook section is changing, what the new language is, and why, with legal requirement, policy decision and cleanup given as the reasons. Step 2 tells Claude to read the current handbook section and show the diff in this form:

```diff
- [old language]
+ [new language]
```